Going through old statements, a café owner finds a Google Play charge for a Claude subscription that's no longer active, and she wants it looked at. For an inactive subscription purchased on Claude for Android, she needs to contact the Claude Support team and give them one of two identifiers:

- the email address associated with her Google Play account, or
- her GPA order number, which appears on the Google Play receipt.

The order number follows this format:

```
GPA.xxxx-xxxx-xxxx-xxxxx
```

Either identifier lets the Support team further review the charge and her refund eligibility. Supplying it starts a review and doesn't guarantee a refund, since Claude plan payments are non-refundable except as Anthropic's Consumer Terms of Service provide or the law requires.